**Reading the import block of a Java class that talks to Claude**

The imports at the top of a file reveal how the Anthropic Java SDK divides its work. A small program that sends one message needs four of them:

```java
import com.anthropic.client.AnthropicClient;
import com.anthropic.client.okhttp.AnthropicOkHttpClient;
import com.anthropic.models.messages.MessageCreateParams;
import com.anthropic.models.messages.Message;
```

The first two concern the client. A field or local variable is declared as `AnthropicClient`, while the object assigned to it comes from `AnthropicOkHttpClient`, one package deeper, by way of `AnthropicOkHttpClient.fromEnv()` or a chain that opens with `AnthropicOkHttpClient.builder()` and closes with `.build()`.

The last two concern the exchange. `MessageCreateParams` describes the request and `Message` is what `client.messages().create(params)` hands back. A `Message` holds content blocks, so its text is reached by streaming over them:

```java
AnthropicClient client = AnthropicOkHttpClient.fromEnv();

MessageCreateParams params = MessageCreateParams.builder()
    .model("claude-opus-5-6")
    .maxTokens(16000L)
    .addUserMessage("Why do leaves change color in autumn?")
    .build();

Message response = client.messages().create(params);
response.content().stream()
    .flatMap(block -> block.text().stream())
    .forEach(textBlock -> System.out.println(textBlock.text()));
```

One class that some projects need falls outside the `com.anthropic` prefix altogether. `GoogleCredentials` is imported from `com.google.auth.oauth2`.

When the import for an SDK class is unknown, the `anthropic-java-core` jar answers the question. Running `jar tf <anthropic-java-core jar> | grep -i <term>` prints the entries that match a search term, and `javap -classpath <jar> com.anthropic.models....` serves to look up a class or the name of a builder method.